**What is Unblocked, the thing I saw in the Claude marketplace?**

Unblocked is a plugin listed on the Claude marketplace at claude.com/marketplace/plugins/unblocked. Its tagline there reads "Bring full context to every agent and AI tools," and the listing describes it as "the context layer for agentic software development." Agentic software development means building software with AI coding agents that carry out tasks. In Unblocked's own description, the context layer is the part that supplies those agents with knowledge drawn from a team's code, conversations, issues, docs, product and production systems. The marketplace page for Unblocked offers an "Add to Claude" link.